**Which calls need an answer from your application?**

Calls need your answer when the tool's policy requires approval every time, or when the server evaluated the call and came to no determination. In Claude Managed Agents, a beta feature, the first case is the `always_ask` policy and the second arises under `auto`. Such a call reaches you on the session's events as `agent.tool_use`, `agent.mcp_tool_use` or `agent.custom_tool_use`, and the reply you send back is `user.tool_confirmation`. The outcome recorded for both cases, in the event's `evaluated_permission` field, is `ask`.